Kwame, a backend developer, asks Claude to call an AWS service and gets back a gateway error. He starts checking the AWS status page and his IAM permissions. The response was HTTP 502, with a reason that began:

```
injection failed ("<connection name>")
```

On a Claude Tag custom connector with the **AWS SigV4** credential type, this response means that Agent Proxy couldn't sign the request. Agent Proxy is the component that attaches the real AWS signature to outbound requests using the stored credential, so the failure is at the signing step on the way to AWS.

The reason text names the cause, so Kwame should read all of it. Claude Tag's troubleshooting entry "An AWS request fails after a successful sign-in" lists each cause and its fix. Kwame's connector stores an access key and involves no sign-in, but the causes and fixes are the same for it.